# Rewrite or reject: two responses to an unsupported schema constraint

Claude's structured outputs accept only a subset of the JSON Schema language. An SDK that is handed a schema outside that subset can either reshape the schema or refuse it, and the Claude SDKs include both behaviors.

## Rewriting

Most SDK helpers take the first path. Constraints the feature does not support, for instance `minLength`, `maxLength`, `minimum` and `maximum`, are taken out and restated as text in the field's description. All objects gain `additionalProperties: false`, and string formats are filtered down to the supported list.

Claude therefore sees a simpler schema than the one the developer wrote. An integer field declared with `minimum: 100` arrives as a plain integer whose description now carries `{minimum: 100}`.

The original schema can still matter on the way back. A helper that validates responses compares the reply, inside the developer's code, with the schema as first written and with every one of its constraints, so `minimum: 100` is tested there. That last step is conditional: a helper without response validation does not perform it.

## Rejecting

The Java SDK takes the second path. It transforms nothing, and its local schema validation rejects unsupported constraints. The SDK generates schemas automatically from Java classes so that they align with the supported subset, and `outputConfig(Class<T>)` checks the schema derived from the given class. This local check needs no request. A separate, remote validation happens at the API when the request arrives.

| | Most SDK helpers | Java SDK |
|---|---|---|
| Unsupported constraint | Removed and added to the description | Rejected by local validation |
| Schema transformed | Yes | No |